Leaving thinking unconfigured means opposite things on two models. Claude Opus 4.8 doesn't think unless the Messages API request asks it to, whereas Claude Fable 5.2 applies adaptive thinking, deciding for itself when and how much to reason, even though the `thinking` field is missing. The first item in a Claude Fable 5.2 response may therefore be a `thinking` block, with the `text` block after it. A parser that reads `content[0].text` should be rewritten to check each content block's `type`:

```python
text_blocks = [block for block in content if block.type == "text"]
```